**Which existing entry collided with my Claude Tag domain request?**

Your logs from the Claude Tag API (beta, Claude Enterprise only) show the text "another Bundle Domain of the bundle has the same match and action". The Bundle already holds an equivalent domain entry, and the response points straight to it, so there is no need to compare entries by hand: read the ID from `error.details.domain_id`. The error code behind that text is `domain_already_exists`.